Release 3.0.0 is the cutoff for applying the Claude Enterprise MCP tunnel troubleshooting steps to one class of tunnel. Open the tunnel's page in claude.ai and check whether **Connect tokens** is absent, or whether a **Beta token** or **Beta** badge is present. If so, it is a research preview tunnel. Below 3.0.0 the steps don't hold for it, and two routes remain: upgrading from research preview, or getting in touch with the Anthropic account team.